**The `oldest_queued_at` field in work queue statistics**

`oldest_queued_at` belongs to the `BetaSelfHostedWorkQueueStats` object that the Claude API's beta Get Queue Statistics endpoint, `GET /v1/environments/{environment_id}/work/stats`, returns. Its value is an RFC 3339 timestamp for the oldest item in the environment's work stream. Despite its name, the field includes pending items (polled but not acknowledged) as well as queued ones. The type is string or null, and it is null when the stream is empty.